**Versioning in a manual marketplace**

A manual marketplace, the kind of Claude organization plugin marketplace that admins on Team and Enterprise plans fill by uploading ZIP files, handles updates by plugin name. When an uploaded plugin has the same name as one already there, it is saved as a new version of that plugin. Deleting the old one beforehand is unnecessary, and the upload doesn't delete earlier versions.